While reviewing a colleague's agent definition for an auto-parts wholesaler, Tomás notices a mismatch. The custom tool is defined as `lookup_part`, but the list that limits which tools may supply links to open spells it `Lookup_Part`. His colleague assumes capitalization makes no difference.

It does. In Claude Managed Agents (beta, header `managed-agents-2026-04-01`), the web_fetch tool's `url_sources` setting accepts `only` and `except` lists made of `tool_reference` entries. Each entry's `name` is 1 to 128 characters and is compared exactly, so upper and lower case letters count as different. A name under `client_tool_results` must also be a custom tool in the same `tools` array of the `POST /v1/agents` request. Tomás copies the name letter for letter:

```json
{
  "name": "web_fetch",
  "url_sources": {
    "client_tool_results": {
      "type": "only",
      "tools": [{"type": "tool_reference", "name": "lookup_part"}]
    }
  }
}
```

This object goes in the `configs` array of `agent_toolset_20260401`.